A developer who has not set up a design system can still get a prototype that follows the product's existing look. Because Claude can read the project's code, it can take the colors, type and spacing directly from what is already there, and nothing has to be configured first. To use this approach, request the Claude Design design from a Claude Code session running inside the repository. Setting up a design system is still the recommended option.